**Review: a first draft of Claude project instructions**

Project instructions tell Claude how to behave in every conversation inside a project, which is a workspace with its own chats and uploaded documents. A marketer submitted this setup for review.

```
Description: Marketing content for our B2B software product. Avoid jargon.
Instructions: Write good blog posts.
```

**Comment 1: the guidance is in the wrong field.** Claude does not directly see a project's description, which exists so that the marketer and teammates understand what the project is for. Both the B2B context and the rule about jargon need to move into the instructions.

**Comment 2: the instructions are too thin.** Good ones typically cover context about the work, process, tone and style preferences, and specific requirements. They can also set expertise level and response style.

**Comment 3: a recurring task can be automated.** The marketer often uploads meeting transcripts and wants each one summarized the same way. One instruction can define that workflow.

Revised instructions:

```
This project is for creating marketing content for our B2B software product.
First consider a blog structure that will entice this audience, then write the draft.
Use a professional but conversational tone. Avoid jargon when possible.
Always include a call-to-action at the end of marketing copy.
When I upload a meeting transcript, create a structured summary using this template.
```

The first four lines supply context, process, tone and a specific requirement, in that order. The last line is the automated workflow.

To apply the revision, click "Add" or "+" next to "Instructions," enter the text, and click "Save instructions." From then on it covers every chat in the project and operates alongside the marketer's user preferences.